**How do I fetch the details of just one workspace in my Anthropic organization through the API?**

Use the Get Workspace endpoint of the Claude API, which belongs to the beta organization workspaces group. It is a `GET` request, and the ID of the Workspace you want goes at the end of the path:

```
GET /v1/organizations/workspaces/{workspace_id}
```

Replace `{workspace_id}` with the ID of the Workspace. The call retrieves that single Workspace and returns it as a `BetaWorkspace` object. When you call the Claude API directly, the full address is `https://api.anthropic.com/v1/organizations/workspaces/$WORKSPACE_ID`, where `$WORKSPACE_ID` is a shell variable holding the ID.